**How to run finance work in Cowork with Claude Opus 4.6**

Cowork is a way of using Claude inside the Claude desktop app. These steps reflect the product as Anthropic described it on February 5, 2026.

1. **Check your plan and computer.** At that date Cowork was a desktop-only research preview in beta, open to all paid Claude plans. It started on Mac, and Windows was described as coming soon.
2. **Choose a folder.** Give Claude access to a desktop folder that you select. Claude can read, edit, and create files directly in it.
3. **Add a plugin if one fits.** A plugin bundles skills, which specify how to complete a task, with connectors to data on other platforms. Anthropic's corporate finance plugin covers common workflows like journal entries, variance analyses, and reconciliation. You can also build your own plugin to match how you work.
4. **Start several analyses at once.** While Claude creates each deliverable, steer its thought process so that the result meets your standard.
5. **Look at the first pass.** According to Anthropic, spreadsheets, presentations, and similar structured outputs came out right on the first pass more often with Claude Opus 4.6. The company measures such creation work with GDPval-AA, a measure of complex knowledge work, and with its own Real-World Finance evaluation. Its published example compared first-pass outputs from Opus 4.5 and Opus 4.6 on commercial due diligence for a potential acquisition, which it said would typically occupy a senior analyst for two to three weeks.
6. **Review the output yourself.** Anthropic warned that AI for finance remains an active frontier. Users should keep checking that Claude's outputs meet their specifications, and human judgment remains essential, particularly when the work is high-stakes.